An advisor with little time before a review can jump directly to the items needing attention, because those flags sit under a heading of their own. They come after the table of positions, since each flag may point to rows in that table, and both follow the short Executive Summary at the top. Summary, table, flags is the sequence Claude is told to use in the brief written by /alts-brief, the alternative-investments skill in Anthropic's Claude for Financial Advisors plugin.